**What exactly is the "Configure Memory" thing in the Claude marketplace?**

Configure Memory is a plugin listed in the Claude marketplace on claude.com. Its listing carries the tagline "Portable memory you own, across your AI assistants." The idea is that there is one memory, called Configure, that goes with you between AI assistants, so the same saved facts and preferences can follow you when you move from one assistant to another. Adding the plugin connects Claude to your Configure profile, which Claude can then read, search, add to, and delete its own saved memories from. You can also view, edit or delete what is in the profile yourself at configure.dev.